A Rust game server generates character dialogue with Claude. Its handler for the monthly spend cap never runs, because an earlier match arm takes every 4xx. In the Anthropic Rust SDK, the first matching arm wins, so narrower patterns go first. `CallError::Api(error)` matches every Claude API error response, and guards narrow it. These arms are in a working order:

```rust
CallError::Api(error) if error.error_code() == Some(&ErrorCode::EnforcedSpendLimitReached) => { /* spend cap */ }
CallError::Api(error) if error.kind() == ApiErrorKind::RateLimit => { /* 429 */ }
CallError::Api(error) if error.is_client_error() => { /* every 4xx */ }
CallError::Api(error) if error.is_server_error() => { /* every 5xx */ }
```

The first guard tests one error code, a value naming a specific cause; the Messages API adds this one to its spend-cap 429. `ErrorCode` is in `anthropic::error`. The second guard selects one HTTP status, and the last two select status ranges.